**Discovering midway that the criteria were wrong**

An investment club treasurer once ran a long list of companies through a single analysis and realized at the end that she had been comparing the wrong measures. Everything had to be redone, and each company had only been skimmed anyway.

Working with Claude in small batches addresses both complaints. When she sends a group of 5-10 companies instead of the whole list, each batch receives thorough analysis. The pause between batches also lets her refine her criteria based on the initial findings. If the first group shows that a different metric matters more to her, she changes the prompt before sending Claude the second group, and combines the results from all groups at the end.